A merchandiser at a garden-center chain moved to a different department and lost his role on the self-hosted Claude Managed Agents server. His weekly plant-restocking agent still starts sessions under his name.

Losing a role or leaving doesn't stop a person's scheduled deployments, the jobs that run agents at set times. An administrator stops them permanently in four steps:

1. Look up the person's subject in the identity provider. It's their `sub` claim unless `subject_claim` is set to another.
2. List scheduled deployments with the percent-encoded subject in `created_by_ids[]`, sending both the `managed-agents-2026-04-01` and `self-hosted-2026-12-01` betas, or the server lists everyone's.
3. Check that each result names the person as creator.
4. Archive each one.

If he also had the server API key, the deployments created with that key need review too.